Claude can draft an investment memo within a single conversation. Through connectors, which give it access to financial data providers, Claude queries platforms such as Daloopa and S&P Global from natural-language requests, analyzes the results with source citations, and generates a Word document ready for investment committee review. That one request replaces collecting figures across several browser tabs, copying metrics into spreadsheets, and formatting a document from scratch. The workflow uses capabilities available to Claude Enterprise customers, and the financial data connectors may require existing subscriptions or licenses with the underlying providers.